`StartRawRecording()` is a method of `IMeetingRecordingController` in the Zoom Meeting SDK, and despite its name it does not create a file. The Zoom plugin's Meeting SDK Bot (Linux) guide flags this as IMPORTANT: the call enables access to the raw audio and video data streams. Once the raw data arrives, persisting a recording is the developer's job.

```cpp
// Start raw recording (enables raw data flow)
SDKError err = recordCtrl->StartRawRecording();
```